**Q: The earlier mark covers products that aren't the same as ours, so I figured the goods factor is a non-issue in Anthropic's clearance skill. Right? And how does it size up the other mark?**

Not quite. According to the `/ip-legal:clearance` skill in claude-for-legal, similarity of goods or services does not turn on whether the goods are identical. The question is whether consumers would expect them to come from the same source, so different products can still draw a flag.

The earlier mark's strength is a separate factor. The skill has Claude rate the prior mark as fanciful, arbitrary, suggestive, descriptive or generic, and note any evidence of fame. It states that a strong prior mark gets wider protection. Both factors are reported as flags showing what cuts each way, with the decision left to an attorney.